An embroidery shop gave its agent a one-line instruction: take today's orders from the chat app, set them up in the stitching program, and update the job board. Running on Claude Sonnet 5, the agent sometimes types where it should click or opens a window nobody mentioned.

This matches a known limitation of Claude's computer use tool, the feature that lets Claude work a desktop through screenshots, mouse, and keyboard. Claude Sonnet 5, like the other models that use the tool, might make mistakes or hallucinate when selecting tools, or take unexpected actions to solve a problem. Reliability might also be lower with niche applications and with multiple applications at once, and this job has both.

The remedy is careful prompting for complex tasks. The developer rewrites the instruction into smaller steps, names the application for each step, and describes targets by position, such as "the blue Submit button in the bottom-right."